**`helm upgrade` fails with the values files I carried over**

*Question:* I'm taking self-hosted Claude Managed Agents to 0.20.0 on Kubernetes. I reused my Helm values untouched, since they worked fine before, and `helm upgrade` fails. What did I miss?

**Answer:** Check for the `release` setting, because `helm upgrade` fails without it. Copy the server values file, `cma-server-values.yaml`, and each sandbox values file, such as `cma-values.yaml`, into the top directory of the newly extracted archive. Then add this line to every one of those copies:

```yaml
release: 0.20.0
```

It belongs at the top level of the file, not nested under another key. Setting it in the server file alone isn't enough, since each sandbox values file needs it as well.